A support engineer at a small agency keeps a shared list of error messages from colleagues who talk their prompts into VS Code. One colleague pastes in `Dictation stopped at its 2-minute limit`, and another reports `Dictation stopped at its 10-minute limit`. She wonders whether these are two separate bugs.

Both come from voice dictation in the Claude Code VS Code extension, which turns speech into text in the prompt box, and the wording depends on the version. Before v2.1.332, the extension's two stop messages were `Dictation stopped: no speech recognized for 15 seconds` and `Dictation stopped at its 2-minute limit`. The later wording is `Dictation stopped: no speech recognized for 60 seconds` and `Dictation stopped at its 10-minute limit`. The colleague with the 2-minute message is therefore seeing the wording used before v2.1.332, so she files each older message beside its later counterpart.